Auditing access to compliance data starts from records that the Compliance API writes about most of its own calls. Some calls, successful ones included, produce no record, so absence proves nothing about whether data was read. The records that do exist can be pulled from the Activity Feed:

```bash
curl --fail-with-body -sS -G \
  "https://api.anthropic.com/v1/compliance/activities" \
  -H "x-api-key: $ANTHROPIC_COMPLIANCE_ACCESS_KEY" \
  -H "anthropic-version: 2026-10-21" \
  --data-urlencode "activity_types[]=compliance_api_accessed"
```

For results where `actor.type` equals `api_actor`, the client finds the Compliance Access Key or Admin API key involved in `actor.api_key_id`.